A walk, in the Claude Platform Compliance API, is one pass through the pages of the local session messages endpoint. Its cursors expire 24 hours after the walk began, and an expired one returns a 400 with this message:

```text
The page cursor has expired. Restart the walk without a page parameter; results will reflect the current retention boundary.
```

Restart with no `page` parameter. The new walk uses the retention boundary in effect at its start, so messages that aged out of the retention period meanwhile are no longer returned.